A `self_hosted` environment in Claude Managed Agents (beta) can be driven by prebuilt workers. Four areas make up the configuration of these workers: the flags of the `ant beta:worker` CLI command, environment variables, filesystem paths and SDK helper options. In sessions that use a `self_hosted` environment, the integration is responsible for providing `agent_toolset` results through `user.tool_result` events, and the SDK helpers and CLI do this automatically.